An online furniture store writes product descriptions with Claude on Amazon Bedrock. Its developer plans a Managed Agents session that reworks the whole catalog, and she guesses that switching to Amazon Bedrock (bedrock-runtime) will let her watch those calls in her monitoring tool too.

The switch would not help. What she wants is OpenTelemetry tracing in the Anthropic SDK, which emits a span (a record of one operation) for each request that the SDK sends. Amazon Bedrock and Amazon Bedrock (bedrock-runtime) both list it for the Messages API only, with all models.

Among the AWS offerings, Claude Platform on AWS is the one that lists Managed Agents alongside the Messages API, again with all models. The description writer can stay on Amazon Bedrock and be traced there. For the catalog agent, she uses Claude Platform on AWS, where the SDK traces requests such as the events sent to the session.